**Q: We offer Enterprise Frontier Safeguards to our customers through a workspace. Can Claude Managed Agents sessions run in it?**

No. Workspaces on Enterprise Frontier Safeguards (EFS) always have Anthropic Human Review off, and with it off, Claude Managed Agents runs sessions only when three conditions hold together:

1. You use Claude Platform directly, not through a cloud provider.
2. The workspace uses EFS for your own organization, not to offer it to your customers.
3. No user profile is attached to the workspace.

Yours fails the second. A workspace that met all three could run sessions, but dreams still wouldn't run, because they don't run in any workspace with the review off. A workspace with Anthropic Human Review on avoids these limits.